The UUID in this Claude Compliance API 404 body is the file's underlying identifier:

```text
File not found: 0d3b8f72-6c1e-4a59-b2de-7f4c9a1e5b60
```

It is not the `claude_file_...` ID that the request carried. The body, of type `not_found_error`, comes from the file endpoints and from the generated-file endpoints alike. It appears when a `claude_file_...` ID refers to a file that was deleted, or to one that does not exist in an organization the key can read.